A landlord with a dozen flats asks the agent in Anthropic's email-agent demo (a local-development demo in the anthropics/claude-agent-sdk-demos repository) for a reusable way to send late-rent reminders. Then he worries that once the file exists, tenants will start getting emails he never approved.

They will not. In this demo, an action template defines an operation and its parameter schema, but creating it runs nothing. During a conversation the agent fills in parameters for the situation at hand, which turns the template into an action instance shown as a button in the chat. The action executes with those pre-filled parameters only when he clicks that button. The action-creator skill draws the contrast directly: actions are user-triggered, clicked in chat, while listeners are event-triggered and automatic. A reminder built as an action waits for his click.